**How do I add Claude as an app in Entra? What if it's not in the gallery?**

In the Entra Admin Center, open **Enterprise applications → New application** and search the gallery for "Claude". Select it if it appears. When the gallery doesn't list it, you create the app yourself: choose **Create your own application**, name it "Claude", select **Integrate any other application you don't find in the gallery**, and click "Create". This application is where you then configure SAML single sign-on for Claude with Microsoft Entra ID, for a Team plan, Enterprise plan, or Console organization.